A database developer at an insurance company is designing a table for daily Claude project activity and needs the columns before writing the loader.

The Claude API's beta Get Chat Project Usage endpoint, `GET /v1/organizations/analytics/apps/chat/projects` (Claude Enterprise plan, `read:analytics` scope), returns a `data` array of `BetaAnalyticsProjectActivity` rows. Each row has `project_id`, a tagged identifier of the form `claude_proj_...`, and `project_name`. Activity comes in `message_count` (messages sent in the project on the requested day), `distinct_user_count` and `distinct_conversation_count`. Origin comes in `created_at` and `created_by`. Columns for `distinct_conversation_count`, `created_at` and `created_by` must allow null.

```json
{
  "created_at": "2019-12-27T18:11:19.117Z",
  "created_by": {"id": "id", "email_address": "email_address", "type": "user"},
  "distinct_conversation_count": 0,
  "distinct_user_count": 0,
  "message_count": 0,
  "project_id": "project_id",
  "project_name": "project_name"
}
```